**Which status marks a successful final result for an async tool call?**

*I answered Claude's call with `"status": "running"` and now the background job has succeeded. I assume there's a matching success status I must set?*

In Anthropic's async tool loop tutorial for the Messages API, the successful final result has no `status` field at all. It's a `tool_result` block that reuses the original call's `tool_use_id` and puts the tool's output in `content`. In the Python program, `future` is the finished `concurrent.futures` future that ran the work:

```python
result = {
    "type": "tool_result",
    "tool_use_id": tool_use_id,
    "content": future.result(),
}
```

For the tutorial's stand-in test tool, that content is a summary in the form `{package}: 227 passed, 1 failed (test_login)`. Failing tests in the summary don't add a status, since the call itself returned normally.